Keep-alive requests refresh the 5-minute prompt cache during a pause, and Anthropic measured them with `max_tokens: 1` on a triage job. Against the 1-hour cache setting, they cost 7.7% less on Claude Sonnet 5 with 5% of turns paused and about the same with 10%. Claude Opus 5 showed no measurable difference at either share. Both models paid more for keep-alives when a pause of 6 minutes or more came before every turn. On Claude Sonnet 5 and Claude Opus 5, use the 1-hour duration instead.